**Q: I never know how to phrase the big question for a history unit. What does Anthropic's `k12-lesson-plan-creation` skill count as a good one?**

The skill calls it a compelling question, and its social studies guidance sets four requirements. The question must be genuinely contestable, not a yes/no or a factual lookup. It must be civically or humanly resonant, so students feel it matters. It must be answerable through historical evidence, and its complexity must suit the grade band. If you don't supply one, Claude is told to draft it. The examples grow with age: "Why do people move to new places?" for K–2, "Was Westward Expansion good for America?" for 3–5, "Was World War I inevitable?" for 6–8, and "Did Reconstruction succeed or fail — and for whom?" for 9–12.